A theater's rehearsal scheduler moved from Claude Opus 5 to Claude Fable 5.1 mid-season. In a test, the developer edits the cast list in the first message of a migrated chat and resends it. The old reasoning is accepted, and the developer concludes that edits are harmless.

That holds only for the older blocks. The Claude API's prefix check tests whether the conversation before a `thinking` block is unchanged. A Claude Opus 5 block carries no conversation record for Claude Fable 5.1 to compare, so an edit made ahead of it does not invalidate it.

Blocks that Claude Fable 5.1 produces do carry that record. A migrated conversation can break only on those new turns. Once the chat contains one, the same cast-list edit gives a 400 when `prefix_mismatch_behavior` is `"error"`, or a `prefix_binding_mismatch` drop when it is `"drop_block"`. The test needs at least one Claude Fable 5.1 turn.